`tools_changed` is a `cache_miss_reason` type from Claude API cache diagnostics, meaning the `tools` array is not the same as in the previous request. Tools may have been added, removed or reordered between turns, or a tool's `input_schema` JSON may have been serialized non-deterministically. The fix is to send the same tool list on every turn, in a fixed order, with schemas serialized deterministically, for example by sorting keys.